`experimental` is a frontmatter map of experimental options for a Claude Code subagent, available in v2.1.248 or later. Its `cacheTtl` key chooses the prompt cache lifetime for that subagent's requests and takes `5m` or `1h`. Write the key inside the map, not at the top level. Claude Code ignores other values, ignores `1h` while your Claude subscription is using usage credits, and reads the field only from subagent files.

```yaml
---
name: repo-auditor
description: Audits a large repository and reports what it finds
experimental:
  cacheTtl: 1h
---
```